**Q: First time using this API. What's the least I have to put in the body to create a Claude Tag Bundle, and are there rules for the name?**

One field is enough: `display_name`, the Bundle's name. It is the only required body parameter of the beta Create Bundle request, `POST /v1/organizations/claude_tag/bundles`.

```json
{"display_name": "Support team"}
```

The name must fit on a single line, must not be blank, and can take up to 200 bytes in UTF-8. The limit counts bytes, not characters. Uniqueness isn't required, so another Bundle can carry the same name. The other two body parameters, `description` and `instructions`, are optional. A Bundle is a named set of access Claude can use in a Slack channel or workspace.